**Q: How does the catalyst-calendar skill group events, and is its earnings category just quarterly report dates?**

The catalyst-calendar skill in anthropics/financial-services sorts catalysts into four categories: earnings and financial events, corporate events, industry events and macro events. The first of these is wider than quarterly reports. It does record the quarterly earnings date and time, noting whether the report comes pre-market or post-market. Alongside that, it lists the annual shareholder meeting, investor day or analyst day, and capital markets day. Debt maturity and refinancing dates also fall in this group, so a company's upcoming debt deadline is filed with its earnings date under earnings and financial events.